A concert venue's seating-question bot has a SPIRE identity, and its developer has already decided which identity to match. What remains is saying who the bot acts as on Claude Platform, in which workspace, and for how long.

Those settings sit beside `match` in a Workload Identity Federation rule:

```json
{
  "name": "spire-inference-worker",
  "issuer_id": "fdis_...",
  "match": {
    "subject_prefix": "spiffe://prod.example.com/ns/inference/sa/worker",
    "audience": "https://api.anthropic.com"
  },
  "target": {
    "type": "service_account",
    "service_account_id": "svac_..."
  },
  "workspace_id": "wrkspc_...",
  "oauth_scope": "workspace:developer",
  "token_lifetime_seconds": 600
}
```

`issuer_id` points to the registered federation issuer, `target` names the service account, and `workspace_id` names the workspace. The field most easily misread is `token_lifetime_seconds`. It sets the lifetime of the Anthropic access token that the exchange returns, and it does not apply to the JWT-SVID, SPIRE's identity token. The Anthropic SDK refreshes the access token automatically.